A price-comparison bot for used cars leans on server tools for most answers. Its retry code assumes every refusal comes with a discount token, and the developer is puzzled that certain retries run and charge for the same tools a second time.

The assumption is wrong. Under fallback credit, the Messages API beta (`fallback-credit-2026-07-01`) that lowers the cost of retrying on another model, some refusals include no token in `stop_details`. A retry sent without one can execute the server tools again and bill them again. In the Python SDK, the bot can test for the token before deciding:

```python
details = response.stop_details
if details and details.type == "refusal":
    token = details.fallback_credit_token
    if not token:
        print("No credit: a retry may rerun and rebill server tools")
```

Even with a token, a retry that doesn't continue the partial response can rerun those tools.